**Edits that cost Claude its earlier thinking**

An application that changes its tool definitions midway through a conversation alters content that precedes existing thinking blocks, and Claude then no longer uses those blocks. The same follows from revising the system prompt or an earlier message that comes before a block. A block that the current model cannot read also goes unused. Together these conditions make up preserved thinking on Claude Platform.